A user of the Adspirer Search Ads plugin for Claude who wants to see remaining plan usage, or check which Google Ads and Microsoft Advertising accounts are connected and active, runs `/status`. Getting those ad platforms connected to Adspirer in the first place, picking the accounts to work on and taking a first look at what is running are done with a different command, `/setup`.